**Interview question: what goes in the assistant message of a second Skills request?**

*Prompt.* "You use Agent Skills with `claude-opus-5-6` in the Claude Messages API from Python. You need to send a second request that builds on the first response. How do you represent Claude's earlier output, and what else must you send?"

*A strong answer separates two cases.*

When the user asks a new question, the history consists of the original user message, an assistant message, and the new question. The assistant message can be assembled from text blocks alone:

```python
{"role": "assistant", "content": "\n".join(
    block.text for block in response1.content if block.type == "text"
)}
```

The execution state comes along through `response1.container.id`, placed in `container` with the `skills` list, while `tools` still lists the code execution tool that Skills require.

When the response ended with the `pause_turn` stop reason (the API paused a long-running Skill operation), the response goes back as-is:

```python
messages.append({"role": "assistant", "content": response.content})
```

The continuation repeats the same `skills` and `tools` and adds `"id": response.container.id` to `container`.

*Follow-up: how often do you continue?* The candidate should check `response.stop_reason` after each call and stop once it is no longer `pause_turn`. A bound belongs on the loop; `max_retries = 10` with `for _ in range(max_retries)` limits it to ten continuation requests.

*Follow-up: what if the continuation omits the ID?* The request then runs in a new container, and the files that the Skill created earlier in that turn are lost.